**We set `scheduler.sandbox_claim` to `tool_call` on self-hosted Claude Managed Agents a while ago. Now we want the first tool call to respond as fast as possible. What should we change?**

Set it back to `immediate`, the default. This setting (environment variable `CMA_SCHEDULER__SANDBOX_CLAIM`) decides when a worker can start a session's sandbox. With `immediate`, the worker can start it as soon as the session is created, so the first tool call waits least.

You give up the benefit of `tool_call`. Under that value, the sandbox can start only at the session's first tool call that needs it, so a session that never makes such a call uses no sandbox. On Docker Compose, apply the edit to `compose.config.yaml` and check for `healthy`:

```bash
docker compose restart cma-server
docker compose ps cma-server
```